**`PROTECTED_TOOLS` in a lazy-authentication server**

`PROTECTED_TOOLS` is the set of tool names that Anthropic's example TypeScript MCP server for lazy authentication treats as needing sign-in:

```ts
const PROTECTED_TOOLS = new Set(["get_my_orders"]);
```

A protected tool acts on the signed-in user's data, as `get_my_orders` does. Tools outside the set, such as `list_products`, are public, and anyone can call them. Claude can call public tools before the user signs in, so that group should hold only tools that are safe without an identity, such as browsing a public catalog.